**My marketplace validation came back with `valid: true` but also a list of warnings. Is that a bug? I thought warnings would fail it.**

That result is expected. In the report returned by Validate Plugin Marketplace Archive (Plugins API, Claude Enterprise organizations only), which has `type: "plugin_marketplace_validation_report"`, `valid` is true when `marketplace.json` is well-formed and a synchronization into claude.ai would skip no plugin. Warnings never make it false. If your pipeline should stop on warnings, check `plugin_warnings` yourself.

The report also carries `total_plugin_count`, the number of plugins that `marketplace.json` declares. It is 0 when the file could not be read, so a 0 doesn't always mean that the marketplace is empty.